**Requesting Claude Sonnet 4.6 or a late 4-series Opus model in Python**

A request for Claude Sonnet 4.6 on Claude Models on Google Cloud (Google managed) uses a plain, undated ID, `claude-sonnet-4-6`. The same holds for three Opus models: Claude Opus 4.6 is `claude-opus-4-6`, Claude Opus 4.7 is `claude-opus-4-7`, and Claude Opus 4.8 is `claude-opus-4-8`. With the Python SDK, the ID goes in `model`:

```python
from anthropic import AnthropicVertex

client = AnthropicVertex(project_id="MY_PROJECT_ID", region="global")

message = client.messages.create(
    model="claude-sonnet-4-6",
    max_tokens=1024,
    messages=[{"role": "user", "content": "Hey Claude!"}],
)
```